A language-tutoring app on Claude Fable 5.1 waits while students write their answers, usually a little over five minutes. The developer considered pinging the API during the wait, then assumed that extra requests must cost more than paying once for longer storage.

On Claude Fable 5.1, the pricing points the other way. A prompt-cache read costs 0.025x the input price, while cache writes keep the standard multipliers: at launch prices, $20 per million tokens for a 1-hour write against $12.50 for a 5-minute write. A keep-alive request, sent with `max_tokens: 0` on the unchanged prefix every 4 minutes, only re-reads the prefix and is cheap. The 1-hour write premium is the larger bill.

Anthropic's tests found an exception at 45-minute pauses, where keep-alive requests cost more than the premium. The 0.025x ratio describes this model; read prices differ by model.